Ferry Wi-Fi drops often, and the crew's maintenance-log assistant suffers for it. Its developer added a simple retry that reopens the connection, but paragraphs written during the outage never appear on the tablet.

The assistant is a Claude Managed Agents session (beta), read through the Rust SDK. A newly opened event stream delivers only later events, so a retry alone leaves a gap. A lossless reconnect has three steps:

1. Open the stream again with `events.stream(&session.id)`.
2. Read the session's history with `events.list(&session.id).auto_pager()`.
3. Skip every event whose ID the app has already handled.

```rust
let events = client.beta().sessions().events();
let mut stream = events.stream(&session.id).await?;
```

The stream covers what happens next and the history covers the outage. The ID check stops the tablet from printing a message twice or running a tool twice. The same steps apply whether the stream ended or `try_next()` failed.